For a public acquisition target, Valuation Context with its peer comparison (peer comps) is mandatory, and the Ownership Snapshot has to be cut ahead of it when space runs short. Research and development (R&D) and free cash flow (FCF) conversion, calculated as FCF/EBITDA, should both stand out in the Financial Summary. Both rules are stated in the formatting notes of the Corporate Development (Corp Dev) tear sheet template, which belongs to the tear-sheet skill in the S&P Global plugin.